**An ID from another workspace comes back as missing**

Files uploaded to the Claude API belong to the workspace where they were uploaded. If a request names a `file_id` that the caller can't access, the Files API doesn't answer with a separate permission error. It returns the same result as for an ID that was mistyped and never existed: status 404, a message of the form "File `<file_id>` not found.", and a `request_id`. The error type in that response is `not_found_error`.